**Q: Is every endpoint on a self-hosted Claude Managed Agents server authenticated the same way?**

No, the requirements vary by listener. The console, a webpage on the same address and port as the API, loads without any credential for anyone who can reach it. Doing anything in the console takes a sign-in through your identity provider. The Prometheus metrics endpoint, which is off by default, asks for no credential whatsoever. The listener for the egress gateway (an optional proxy between sandboxes and the internet) is also off by default and asks for the gateway's key. API requests use a credential that you set or created, that your identity provider issued, or that the server generated.